The Marketplace Publishing & ISV Guide in the partner-built Zoom plugin, hosted in Anthropic's knowledge-work-plugins GitHub repository, lays out six steps for publishing a Zoom Marketplace app:

1. Development: build and test thoroughly.
2. Submit for review in the Marketplace portal.
3. Review period.
4. Address feedback by fixing any issues found.
5. Approval: the app goes live.
6. Maintenance: monitor, update and support the app.